**New to this: can I control how much of Claude's earlier reasoning carries forward in a multi-turn conversation?**

You can, through thinking block clearing, a context editing strategy on the Claude API with the type `clear_thinking_20251015`. Context editing is in beta and requires the header `context-management-2025-06-27`. The strategy manages the `thinking` blocks that come from earlier assistant turns.

The choice is between continuity and space. Keeping more thinking blocks maintains reasoning continuity from turn to turn. Clearing them more aggressively saves room in the context. You express the choice through the strategy's `keep` parameter. Prompt caching is affected too: kept thinking blocks preserve the prompt cache, while clearing them invalidates the cache at the point where the clearing occurs.